**Q: With the ticket-triage skill, each ticket gets exactly one category and nothing else, correct?**

No. The ticket-triage skill in Anthropic's customer-support plugin (GitHub repository anthropics/knowledge-work-plugins) tells Claude to give every ticket a primary category, and it also allows a secondary category, which is optional. Category is only one of the labels from the "Categorize and Prioritize" step. Claude is also told to assign a priority from P1 to P4, based on impact and urgency, and to identify the product area that the issue maps to. A triaged ticket therefore carries a primary category, possibly a secondary one, a priority level and a product area.